Three commands in Anthropic's `litigation-legal` plugin open, update and close a matter, with `[slug]` identifying the matter:

```
/litigation-legal:matter-intake
/litigation-legal:matter-update [slug]
/litigation-legal:matter-close [slug]
```

`matter-intake` runs uniform intake, writing `matters/[slug]/` and appending to `_log.yaml`. `matter-update` appends a dated event to the matter's history and refreshes the log's `last_updated`. `matter-close` archives the matter out of the active portfolio, where it is retained rather than deleted.